**Where the fast mode beta header must stay**

Dropping the `fast-mode-2026-02-01` beta header from every request would be a mistake for code that calls several Claude models in fast mode. Anthropic made the header unnecessary only for Claude Opus 5.5, the model whose fast mode research preview ended. Its changelog tells developers to keep the header wherever fast mode remains a research preview, and at the time of that announcement this meant two models: Claude Opus 5 and Claude Opus 4.8.